A Claude API response that ends with `stop_reason: "max_tokens"` has hit the limit on the request's total output. Thinking counts toward that limit along with the response text, so a value chosen with only the answer in mind may be too small. Lowering `effort` steers Claude toward shallower thinking without promising a specific number of tokens. The setting that acts as a true ceiling on thinking costs is `max_tokens`, and it should leave room for the reasoning and the reply together.